**Q: Beyond basic trends and rankings, which chart types does the /create-viz guide suggest for things like spreads, correlations, maps and flows?**

A: The chart guide in the create-viz skill, part of Anthropic's Data Analyst plugin, pairs each data relationship with a recommendation:

- A distribution of values calls for a histogram or box plot.
- Correlation between two variables calls for a scatter plot.
- Comparing two variables over time calls for a dual-axis line chart or a grouped bar chart.
- Geographic data calls for a choropleth map, which shades regions by value.
- A flow or process calls for a Sankey diagram.
- A matrix of relationships calls for a heatmap.

Claude is told to draw on these pairings when the user has not named a chart type.